**Our RFQ has 40 lines and one of them has no material called out. Will the quote-build skill in Claude for Manufacturing refuse the whole thing?**

No. The quote-build skill in Anthropic's Claude for Manufacturing plugin works from an intake form, the structured record of the customer's request. It tells Claude to refuse to price any line item that has no quantity or no material, but to quote every other line and list what is blocked along with the reason. The skill uses almost your exact case as its example: a 40-line RFQ with one underspecified item "produces 39 prices and one question, not silence."